Seeing the files that a Claude Managed Agent wrote to persistent memory, along with a timeline of their edits, doesn't require the command line. Both the file tree and the edit timeline can be browsed in the Console at platform.claude.com by opening Memory Stores and choosing the store by name. In Anthropic's "Agents that remember" workshop, published in anthropics/cwc-workshops, the store to choose is `cwc-memory`.